Six tools are listed on a Claude Marketplace page devoted to screen recording and automatic issue context. Five of the names begin with "get": `getDetails`, `getConsoleLogs`, `getNetworkRequests`, `getScreenshot` and `getUserEvents`. The sixth, `analyzeVideo`, is the only one that does not share that prefix. Together they make up the tool set of Jam's MCP, shown under the Tools heading of the Jam listing.